Consider a nightly job that runs a Claude Managed Agents session while the team is offline. Partway through, a tool call pauses for approval. The code reading the session's event stream is responsible for answering, and since nobody is observing, the correct answer is `deny`. Approving all paused calls with `allow` just to keep the job moving is never the right design. Pauses of this kind can occur when the agent uses the `auto` permission policy.